**Q: We have a test that fails on every run. I figure the flakiness analysis in the Quality Supervisor plugin would report it as flaky. Correct?**

No. The `analyzing-test-flakiness` component in Quality Supervisor, a Claude marketplace plugin for Qase, uses a narrower definition. Its listing describes genuinely flaky tests as "cases that both pass and fail". A test that never passes doesn't meet that definition.

Drawing this line is part of the component's purpose: it finds the flaky tests in a Qase project and separates them from tests that are simply broken. The listing says to use it when someone asks which tests are flaky, unreliable or unstable.